# Choosing a Windows deployment method for Claude Desktop on 3P

Claude Desktop on third-party (3P) is the standard Claude Desktop app plus a managed configuration that turns on third-party inference mode. On Windows it ships to managed fleets as an `.msix` package. Installing that package needs administrator rights, so the administrator provisions it for all users of each device. Every user, standard users included, receives the app after their next Windows sign-in.

The right method depends on your distribution tool and, for Intune, on your update policy.

| Your situation | What to do |
| - | - |
| Intune, auto-update enabled | Deploy a Win32 app with Anthropic's install and detection scripts, and set **Install behavior** to **System** |
| Intune, auto-update disabled with `disableAutoUpdates` | Deploy a line-of-business app in device context, assigned to a device group |
| Any other software-distribution tool | Run `Add-AppxProvisionedPackage` from the system account or an elevated PowerShell session |

Anthropic's Intune scripts are at https://downloads.claude.ai/releases/enterprise/intune/Claude-Intune-README.md. The full command for other tools is:

```powershell
Add-AppxProvisionedPackage -Online -PackagePath <path to .msix> -SkipLicense
```

## The option to avoid on managed devices

The Windows download on claude.com/download is Claude Setup (`Claude Setup.exe`), an interactive installer meant for one device. For Windows devices that you manage, deploy the `.msix` package or the offline installer, and tell users not to run Claude Setup. When no administrator approves it, Claude Setup can offer the legacy `.exe` install. That install has no virtual machine, which limits what Claude can do in tasks, the mode where Claude works with files and tools on the user's device.